**Speeding up an interactive Claude Code session on Google Cloud's Agent Platform**

Every new interactive Claude Code session on Agent Platform needs fast mode switched on again. A terminal user begins by opening `/model` and picking Fable 5.2 or Opus 5.6, the two models that offer this faster, more expensive mode on that provider in the global region and the US and EU multi-regions. A session that is on a model lacking fast mode there gets moved to one of the pair when the mode is turned on. The command that does this is `/fast`.